**Q: "No module named 'claude_agent_sdk'" in the Agent SDK workshop. I'm sure I ran pip install. Ideas?**

If you did install, the packages probably landed in a different Python environment from the one you are running. In Anthropic's anthropics/agent-sdk-workshop repository, this error has two causes: the requirements were never installed, or they were installed into another environment. Compare where `python` and `pip` point, then reinstall:

```bash
# Make sure you're using the same python/pip
which python
which pip

# Reinstall
pip install -r requirements.txt
```

The two paths should belong to the same environment. If you manage Python with `pyenv`, `conda` or a virtualenv, confirm that the right environment is active before you rerun the install and start the agent.